Time spent paused can still count as idle time for a session on self-hosted Claude Managed Agents, so a session may be past its idle limit by the moment its agent is unpaused and may lose `/workspace` soon after. Which setting defines the limit depends on the deployment. Kubernetes installs use `dispatcher.retentionDays`, while Docker Compose installs read `CMA_SANDBOX_WORKSPACE_KEEP` from the `.env` file.